In Agent Battle, Anthropic's workshop demo on Claude Managed Agents, the `mining` skill includes a crafting step that comes ahead of any diamond mining in Minecraft. The agent is told to craft an iron_pickaxe first. The recipe that the skill gives is 3 iron_ingot plus 2 sticks, and the crafting happens at a crafting_table that has been placed.